**Answering an MCP server's mid-call question at the keyboard**

One prompt for each form field plus a review step, or a printed URL and a wait for your confirmation: these are the two things you can see when an MCP server needs input before a call can finish. The first is form mode and the second is URL mode. The trigger may be a task in the `input_required` state, a modern MRTR round, or a legacy `elicitation/create`. This inline prompting is how the experimental MCP Inspector client `mcpdo` handles elicitation, and it applies only when the command runs on an interactive TTY.